The owner of a small bookkeeping firm tells her developer to keep the receipt-sorting agent cheap. The agent runs on Claude Managed Agents (beta) with the `multiagent_20261001` type, and the developer wants a cost-saving choice that survives the routine prompt tweaks he ships each week.

He should turn off dynamic workflows, the runs an agent can start for many-piece work. They are enabled by default on this type, and every agent in a run uses tokens. When workflows aren't wanted or cost must stay down, the setting is:

```
workflows: {"type": "disabled"}
```

Later updates that leave `workflows` out keep it off, so a weekly edit to the `system` prompt changes nothing here. One value does undo it: an update that sends `workflows: null` enables workflows again. If his deploy script fills unused fields with null, he needs it to omit `workflows` or resend the disabled value.